**The file ID as a handle**

In the Claude API's Files API, a file and the question about it travel separately, and an identifier joins them. The Anthropic Rust SDK makes this visible as two API calls. First, `client.files().upload(upload).await?` sends the file and returns an object with an `id`. Second, `client.messages().create(params).await?` sends a message in which a content block points at that `id`.

A content block is one element of a message, such as a piece of text or a reference to a file. The kind of file decides which constructor wraps the ID. A document such as a PDF uses `DocumentBlockParam::from_file_id`, while an image uses `ImageBlockParam::from_file_id`. For a PDF, the ID is passed by reference, and `.into()` converts the result so that it can share an array with a text block:

```rust
use anthropic::types::messages::{ContentBlockParam, DocumentBlockParam};

let file = client.files().upload(upload).await?;
let question = MessageParam::user([
    DocumentBlockParam::from_file_id(&file.id).into(),
    ContentBlockParam::text("Summarize this report."),
]);
```

Both block types in this listing come from `anthropic::types::messages`. The order of the two calls follows from the data: the block cannot be built until the upload has returned `file.id`.

IDs also matter in the opposite direction. A file that Claude created is fetched with `client.files().download(file_id).await?` and then written out with `.save_to(path).await?`. That write overwrites `path`, so the program should pick the path itself and not reuse the file's own name.

Five methods on `client.files()` make up the set: `upload` and `download` move content, and `list`, `retrieve_metadata` and `delete` serve file management.